**Routing OAuth calls through an MCP tunnel in Claude Enterprise**

OAuth sign-in through an MCP tunnel is a Claude Enterprise setup that sends Claude's calls to an MCP server's OAuth authorization server (the organization's identity provider) through the tunnel, alongside the MCP traffic. It solves the case in which only your own network can reach that authorization server, which leaves members unable to sign in from Claude. You can skip the setup when three conditions all hold: the authorization server is public, the endpoint URLs it publishes are public, and no source-IP allowlist on it blocks Anthropic.